What is an alias for a Claude model, and how does a pinned snapshot work? Questions like these can come up when a team updates its configuration, for instance while moving from the legacy Claude Fable 5.1 (`claude-fable-5-1` on the Claude API, `anthropic.claude-fable-5-1` on Amazon Bedrock) to Claude Fable 5.2. Claude Platform explains aliases and pinned snapshots, along with model IDs themselves, on the page titled "Model IDs and versioning": https://platform.claude.com/docs/en/about-claude/models/model-ids-and-versions.